While budgeting a front-desk assistant for a climbing gym, a developer adds a line item for "renewing" the stored membership handbook every few minutes. Questions arrive about every two minutes in the evening and only every half hour at midday.

Prompt caching on the Claude API needs no separate renewal line. A cache entry has a default lifetime (TTL) of 5 minutes, and each use of the cached content refreshes it for no additional cost. Evening requests two minutes apart keep the handbook's entry alive, each paying the model's cache-hit price for the reused tokens.

Midday is different, because a 30-minute gap outlasts the default. When 5 minutes is too short, a 1-hour cache duration is available at additional cost: 1-hour writes are 2 times the base input price, compared with 1.25 times for 5-minute writes.